Qualified eligibility is the zero data retention (ZDR) rating that Claude Platform gives structured outputs, the stable feature that makes a response follow a JSON schema sent with the request. The rating has three parts. Prompts and Claude's outputs are not stored. The JSON schema that accompanies the request is cached for up to 24 hours since last use. Restrictions apply to Covered Models. A workload running under ZDR can use the feature on those terms, but it is not eligible without conditions.